Kwame wrote handlers on his MCP server to deliver step-by-step repair guides for a bicycle-shop chain, but nothing yet announces to Claude that the guides exist. He needs to know how a server advertises this ability.

His guides are skills, and Skills over MCP requires the server to declare the MCP Skills extension. The declaration goes in the `server/discover` response of a server on MCP revision 2026-07-28. Kwame adds these members, alongside the response's other members, which are left out here:

```json
{
  "supportedVersions": ["2026-07-28"],
  "capabilities": {
    "resources": {},
    "extensions": { "io.modelcontextprotocol/skills": {} }
  }
}
```

`supportedVersions` names the revision, and `capabilities` carries both an empty `resources` object and the extension identifier `io.modelcontextprotocol/skills` with an empty object as its value. The server also keeps answering `initialize` for the earlier revisions that it already serves.